**We've shipped Zoom integrations before, and now design wants a fully branded Mac meeting app. My understanding is that the Zoom plugin's custom UI example still holds on to the default interface as a backup. Have I got that straight?**

You have. Among the macOS Meeting SDK scenarios in the Zoom plugin, a partner-built Claude plugin in anthropics/knowledge-work-plugins, the media-rich custom meeting app keeps a default UI fallback for release safety. Its main interface is custom UI, chosen for two purposes: a branded layout and controlled tool access. The scenario also integrates share, annotation and immersive features into the app.